One thousand ranges is the most that a Claude organization's IP allowlist can grow to, though a list or range already over the limits can stay. Growing past it through the beta Admin API returns 400 `ip_allowlist_too_many_ranges`; remove or combine ranges. Additions plus removals in a single request are capped at 450, beyond which the code is 400 `ip_allowlist_too_many_changes`. New ranges can be no broader than `/8` (IPv4) or `/32` (IPv6). A broader one comes back in `ip_range`, for you to split, with 400 `ip_allowlist_range_too_broad`.